Anthropic's restriction on tunnel access stops internet callers from using an MCP tunnel in Claude Enterprise. It has limits. A system positioned between Anthropic and your proxy can drop traffic, and it can send the proxy requests of its own despite the restriction. The tunnel's TLS session, the encryption from Anthropic to the proxy, doesn't prove that Anthropic sent a request. Each Model Context Protocol (MCP) server must therefore authenticate its callers.